**Record every event first, narrow to text second (synchronous Java)**

Order matters in a synchronous pipeline that writes Claude's text to the terminal and also keeps the whole reply. With the Anthropic Java SDK, the raw events are recorded at the head of the pipeline, ahead of the `flatMap` calls that reduce them to text deltas. The final `Message` is read only after the try-with-resources block ends. The recording step is Java's `Stream.peek()`, given the `accumulate` method of a `MessageAccumulator`.

```java
MessageAccumulator messageAccumulator = MessageAccumulator.create();
try (StreamResponse<RawMessageStreamEvent> streamResponse =
         client.messages().createStreaming(createParams)) { // createParams: MessageCreateParams
    streamResponse.stream()
        .peek(messageAccumulator::accumulate)               // records each event
        .flatMap(event -> event.contentBlockDelta().stream())
        .flatMap(deltaEvent -> deltaEvent.delta().text().stream())
        .forEach(textDelta -> IO.print(textDelta.text()));  // JDK 25 style output
}
Message message = messageAccumulator.message();
```